An existing Azure Kubernetes Service (AKS) cluster hosts a bird-sighting log summarizer, and it was built before anyone planned for pods to call the Claude API under an Azure identity. The operator wants to know the first change to make.

Workload Identity Federation (WIF) with Entra Workload Identity starts by switching on the cluster's OpenID Connect (OIDC) issuer and workload identity, then saving the issuer URL:

```bash
az aks update \
  --resource-group <RESOURCE_GROUP> \
  --name <CLUSTER_NAME> \
  --enable-oidc-issuer \
  --enable-workload-identity

AKS_OIDC_ISSUER=$(az aks show \
  --resource-group <RESOURCE_GROUP> \
  --name <CLUSTER_NAME> \
  --query oidcIssuerProfile.issuerUrl -o tsv)
```

`AKS_OIDC_ISSUER` is needed later for the federated credential, which lets the managed identity trust this cluster's issuer. Enabling workload identity also installs the `azure-workload-identity` mutating webhook, the component that injects identity variables into pods. On AKS the operator adds nothing by hand; manual webhook deployment applies only to non-AKS clusters.